A purchasing manager learns that his software vendor offers a ready-made connection, but the plant's subscription level doesn't include it. The custom-connector skill in Anthropic's Claude for Manufacturing plugin covers this case. When a vendor MCP server exists but the customer's plan tier excludes it, the skill tells Claude to say what the upgrade unlocks so the customer can price the trade-off, and then to drop to the next viable tier of its seven-tier access ladder. A related case is a license that excludes API access altogether. The options then are Tier 4, a read-only database view; Tier 5, a Zapier bridge; or Tier 7, a scheduled export. Claude is also told to say what an API license would buy, which gives the manager something concrete to weigh.